How does the builder of a wedding seating-chart tool prove that a returning planner lands among her own tables, whichever way she logs in from Claude?

The claude.ai test page for sign-up from your connector, a Signing in with Claude beta feature, covers it in three passes:

1. Click **Connect**, then **Continue with Claude** in the dialog box, and finish connecting. The pages should match those on the test server.
2. Log out of the tool, click **Test again** and **Continue with Claude**. The same account should open.
3. Log out once more, click **Test again** and **Use a different login**. The tool's login page should appear; its Claude sign-in button should lead to that account too.

Cleanup follows: remove the connector from Claude, delete the account that the test created in the tool, and log out.